**Comparison: Claude inside Postman and Postman inside Claude**

Postman, the platform for building, testing and managing APIs, connects with Claude in two directions. One puts Claude models in Postman's product, and the other brings Postman's API context into Claude's. Both are described in Anthropic's case study of the company.

| | Claude inside Postman | Postman inside Claude |
|---|---|---|
| What it is | Agent Mode, Postman's AI assistant for API workflows | A Claude Code plugin, a Claude connector and a Claude skill released by Postman |
| Where the developer works | The Postman platform | Claude Code or Claude.ai |
| Testing | Writes tests as part of an endpoint workflow | Tests APIs by running collections |
| Code generation | A full-stack CRUD app, frontend and backend, from a team's APIs | Idiomatic client code |
| Staying in sync | Updates the OpenAPI spec and keeps everything versioned in Git | Keeps Postman workspaces in sync with the codebase |

Agent Mode can start from a single API endpoint and produce the Postman collection, tests, spec update and Git versioning as one complete workflow. It also handles debugging: it can spot a failed request, find the error in backend code, modify and fix the test, and then rerun the request to confirm a successful response.

The plugin, connector and skill serve developers' agentic workflows, so people who prefer Claude Code or Claude.ai need not leave that environment.

Postman's own engineers use Claude Code too. The company adopted it across its engineering teams for daily API collaboration and testing.